A developer runs a code-review bot built on the Claude Agent SDK and wants to stop operating the process that hosts it. The bot plans before editing, responds to slash commands, checks tool calls, and stops after a fixed number of turns. The developer wants to know whether all of that carries over.

Claude Managed Agents (beta, header `managed-agents-2026-04-01`) runs the agent loop in Anthropic's infrastructure, which removes the hosting work. The tradeoff is that several behaviors the SDK supplied automatically become jobs for the client:

- Plan mode becomes a planning-only session followed by a second session that runs the plan.
- Output styles and slash commands are applied in client code.
- `PreToolUse` and `PostToolUse` hooks become client logic for custom tools, or `permission_policy: always_ask` for built-in tools.
- `max_turns` becomes a turn count that the client keeps.

The bot uses plan mode, slash commands, tool checks and a turn cap, so its migration includes client code for each.